The operations director at a furniture manufacturer proposes dropping the weekly human read-through of the instruction folders that staff upload for Claude. Her plan is to let an automated check catch the bad ones.

On Claude Enterprise, that check is Skill content scanning, enabled with the **Plugin security scanning** setting. It applies to custom Agent Skills that members upload or edit in claude.ai or Claude Cowork after it is turned on. Every scan looks for signs of malicious behavior, including:

* hidden code execution
* transfer of your data to an outside service
* instructions that tamper with Claude's safeguards

If scanning is available to the manufacturer, it should be turned on. The read-through stays, however, because scanning complements the manual review checklist and doesn't replace it. Reviewers still read all files, test scripts in a sandbox, and look for hardcoded credentials.